Tomasz builds internal tools and is setting up Google sign-in so that Claude for Excel can call Vertex AI directly. His own scripts catch sign-in responses on a port of his laptop, and he wants the same shortcut here so colleagues can skip copying a code.

That shortcut cannot work for the Claude for M365 add-ins. An Office add-in runs inside a sandboxed browser frame that Microsoft 365 hosts, and no local web server exists there to receive a localhost redirect. The browser tab that handles sign-in also can't reach the add-in frame's storage.

The redirect therefore has to target a registered HTTPS URL, which for Google sign-in is `https://pivot.claude.ai/auth/callback`. That callback page links the two isolated contexts: it displays the one-time authorization code with a Copy button, and each colleague pastes the value back into the add-in inside Office.